Bodies of up to 32 MiB, a 2-minute default read timeout, and 10 minutes for Git paths matching `^/cma-[a-z]+/git/` are the numbers to configure when exposing self-hosted Claude Managed Agents on Kubernetes to outside clients. Using the Files API calls for higher upload limits. The remaining rules concern behavior: leave request paths and headers as they arrive, don't buffer responses, cache nothing, and never send a `POST` again once a server has accepted it. All of these settings belong to the TLS-terminating load balancer or ingress ahead of the `cma-server` Service.